When a member of an organization needs a different organization role, the change can be made programmatically with a POST request to the Claude API. The request goes to `https://api.anthropic.com/v1/organizations/users/{user_id}`, with the member's ID filled into the path. This operation belongs to the beta organization users endpoints, where it is named Update User.